The `/legal-clinic:deadlines --add` block is what the client-intake skill in Anthropic's claude-for-legal legal-clinic plugin emits for each deadline found at intake. It is a fenced code block with seven fields pre-populated from the intake: `case`, `type`, `description`, `due`, `source`, `owner` and `warnings`. The warnings value is given as `[14,7,3,1]`, and the owner is the student.

```
/legal-clinic:deadlines --add
  case=[case slug or client-last-name-keyword]
  type=[response|hearing|statute-of-limitations|discovery|cure-period|filing-window|notice|other]
  description="[one-line description of what is due]"
  due=[VERIFY — student + supervisor compute from triggering event]
  source="[triggering event + statute/rule cite, e.g., 'UD complaint served 2026-05-04, CCP § 1167']"
  owner=[student name]
  warnings=[14,7,3,1]
```